**Running and placing the analytics**

Once a saved portfolio exists in the analytics platform, the portfolio-rebalance-review skill in Anthropic's Claude for Financial Advisors plugin directs Claude to run four reads: allocation, risk, scenario and the platform's fund-health read. The risk read is benchmarked to the closest model that the allocation read returns. The reason is that a benchmarked call returns tracking error along with the active contribution behind it, so a difference in allocation is expressed as its impact instead of merely being named.

The results then go to fixed places in the drift analysis. The Risk & Scenario Analysis section receives three reads: Volatility & risk drivers, Stress test impact, and Allocation vs. closest model. Each can be omitted independently, so a read that failed to come back is dropped alone and never pulls the other two out with it.

Fund health is placed elsewhere, beside the holdings it describes in the Current Allocation section, whether it came from this step or from a further read offered in Step 6. Flagged holdings are marked † and a single line sits under the section: "† flagged by [platform]; not a recommendation".

Net figures from the platform need one further disclosure. The platform's analyses carry an advisor-level fee preference, and that advisory fee colours the net numbers. Claude states the preference in the Data Note beside the figures and points out where it differs from the net-of-fees basis already used for Step 1's performance. It never writes the preference, because changing it is a billing action rather than an analysis artifact and falls outside the skill's scope.